Kofi's Model Context Protocol server triggers cloud deployments that take many minutes, and callers time out while waiting. MCP Tasks fits: for a request that will be long-running, the server responds with `resultType: "task"` and a `Task` object instead of the final result. That object contains four things:

- a unique `taskId`
- the initial status
- `ttlMs`, the task's TTL
- `pollIntervalMs`, the suggested polling interval

Order matters. The task must be durably created before the response is sent, so Kofi's server records the task first and replies second. The client then uses the `taskId` with `tasks/get` to follow the deployment. Kofi may send this kind of response only to clients that declared the `io.modelcontextprotocol/tasks` extension in their per-request capabilities, and his server must advertise the extension as well.